**Connecting eval evidence without doing it by hand**

After an Agent Skill has been graded and reviewed, the evidence is spread across checks that failed, comments from a human reviewer, and execution transcripts logging what the model did in each run. Linking a complaint to a failed check and to the behavior that caused it is tedious manual work. The most effective shortcut is to hand all three kinds of evidence to an LLM and request proposed changes, including in the same prompt the skill's present instructions, its `SKILL.md`.